**Retrieving a day's chat activity by project in the Claude API**

To see how much activity each chat project had on a particular day, an organization can use the Claude API's analytics for the chat app. The request is a GET to the following path:

```
GET /v1/organizations/analytics/apps/chat/projects
```

The data comes back per project and covers the specified day, and moving through the full set of results relies on cursor-based pagination. In the Claude API reference, this operation is named Get Chat Project Usage.